**Q: I assumed the chromatography schema in the instrument-data-to-allotrope skill is a 2024 release like the plate reader one. Is it?**

It isn't. In the ASM schema overview of that skill, which belongs to Anthropic's bio-research plugin, the plate reader schema path contains `REC/2024/06`, but the schema given for chromatography is `liquid-chromatography/REC/2023/09/liquid-chromatography.schema.json`. Note that this is the liquid-chromatography schema of the Allotrope Simple Model (ASM). The key fields listed for it are `retention-time`, in minutes, followed by `peak-area`, `peak-height`, `peak-width` and `chromatogram-data-cube`.